**What SEP-1303 means for MCP servers and their clients**

SEP-1303 (created 2025-08-05, status Final) describes the outcome for Model Context Protocol (MCP) servers that adopt its clarified behavior, which is to return input validation failures as Tool Execution Errors, meaning tool results with `isError: true`. According to the proposal, such servers provide better model self-recovery, because the model receives the error message and can retry with corrected arguments. They also continue to work with all existing clients. The SEP preserves the design as accepted, while the current MCP specification defines the authoritative requirements.